**Troubleshooting: my scheduled deployment stopped creating sessions**

*Applies to scheduled deployments in Claude Managed Agents (beta header `managed-agents-2026-04-01`), which start a session at each cron firing.*

**First check.** List failed run records with `GET /v1/deployment_runs?deployment_id=...&has_error=true` and read `error.type`, which states why session creation was rejected. If a session-creation error paused the deployment, compare the deployment's `paused_reason` as well.

**`agent_archived_error`.** One of the agent's subagents was archived. The next trigger recorded the failed run and paused the deployment. Recovery has three steps, in this order:

1. Update the agent, removing or replacing the archived subagent.
2. Update the deployment, passing the same agent ID in `agent`. A deployment stays on its agent version when the agent changes, and this update is what moves it to the latest one.
3. Unpause the deployment.

**`environment_archived_error`, `vault_archived_error` or `vault_not_found_error`.** These errors are unrecoverable, so the trigger logged a failed run and paused the deployment, mirroring the type in `paused_reason.error.type`. Either fix the resource that the deployment references or update the deployment to use another, then unpause.

**`session_rate_limited_error` or `unknown_error`.** Both are also possible values of `error.type`. Read `error.message` next to the type; a rate-limited trigger is tried again only at the next occurrence.

**No failed run at all, and the deployment is archived.** Look at the deployment's own agent. Archiving that agent archives the deployment in the same operation. Deleting it has a delayed effect: the following scheduled trigger notices the agent is gone and archives the deployment then. No run is recorded in either case, no more sessions follow, and the archived state is terminal.